A data analyst named Tomasz spends most of his day in an AI assistant. When a project exposes a gap in his statistics knowledge, he wonders whether a training platform could come to him there, so that he would not have to go to it.

Udemy Business MCP is Udemy's answer to that question. It is the offering described on the Udemy Business listing in the Claude plugin marketplace, where Udemy writes: "Udemy Business MCP brings our comprehensive AI-powered skills development platform directly into your AI tools." The words "comprehensive" and "AI-powered" are Udemy's own description of its platform.

For Tomasz, the relevant part of the claim is location: by Udemy's account, the skills development platform becomes reachable within the AI tools a person uses. To connect it to Claude, he would select "Add to Claude" at claude.com/marketplace/plugins/udemy-business.